**After a `workflow_run.error` event, should I always expect a run to end, or can there be no run at all?**

Both cases happen in Claude Managed Agents (beta). When the server refuses a dynamic workflow at the start, you get a `workflow_run.error` and no run is created, so there is nothing to wait on.

For a run already under way, the error event comes first and the run's end follows. Check `result.error.type`:

- `"unknown_error"`: the run went over one of the server's other limits, those beyond the stated numbers for threads, lifetime and open runs.
- `"program_error"`: the workflow was found to break a rule for workflows that is not a limit.

Your handler should cover the refused start as well as both endings.